**Visual Studio workloads for the Zoom Video SDK for Windows**

"Desktop development with C++" is the first Visual Studio workload that the Zoom plugin's `video-sdk/windows` skill says to install, through Visual Studio Installer, for work with the Zoom Video SDK for Windows. It should include the MSVC v142 or v143 compiler and the Windows 10/11 SDK, while C++ CMake tools are optional. A second workload, ".NET desktop development", applies to C# applications, and under it the skill lists the .NET Framework 4.8 targeting pack and C++/CLI support.